# Troubleshooting the knowledge-wiki quickstart: four situations

This guide covers the knowledge-wiki quickstart in the anthropics/claude-quickstarts repository, a notebook that builds a markdown wiki from documents and keeps it in a Claude Managed Agents memory store.

**A permission error on `client.beta.memory_stores.create`.** The quickstart runs on Managed Agents (beta), which API organizations have enabled by default. A user who sees this error should ask the organization's admin whether Managed Agents was turned off or whether the API key was restricted.

**The kernel was interrupted during "Run the build".** That cell carries its own cleanup in a `finally` block. The agent is asked to stop the run, the cell waits until the run ends, and only then are the records saved and the session archived. Content already written to the wiki store is kept.

**The cell printed that a session was not archived.** This case needs manual action: archive the session by hand. Until that is done the run is open, and an open run goes on spending until it hits the budget.

**The reprinted workflow does not match the platform's records.** In this quickstart the lead agent writes the workflow, working from one message that gives the goal and names the agents. The notebook's "Check what ran" step, which comes after the run, has the lead agent print that workflow and shows it beside the platform's records. Trust the records when the two differ, since the reprint is only the lead agent's account.